Suppose an agent on the Claude API needs to tell the model its current status on every turn, and the conversation is cached. Stale status lines will pile up in the history, and they should stay there untouched, since altering an earlier turn breaks the byte-exact match that the cache depends on. The fresh line goes last in the newest user turn, past the final cache breakpoint. That spot is the cache-preserving place for per-request text under prompt caching.